**I've managed paid social for years and I'm looking at LinkedIn Ads by Markifact in the Claude marketplace. My understanding is that it can touch bids and spend but I have to sign off first, and that reports can be split by audience role. Do I have that right?**

You do. The marketplace listing says that Markifact's LinkedIn Ads MCP, the component that the plugin uses, manages budgets, bids and targeting for LinkedIn Ads. An adjustment to any of the three is held for you, since the listing states that every change waits for the user's approval. On reporting, it names two breakdowns: job title and company.